**Q: The quarter closed and we missed forecast. Can Claude help me update the model and explain why we missed?**

Yes. After a quarter ends, you can ask Claude to replace the projections in your spreadsheet model with actual results and break down where the forecast diverged from reality. Give it both figures and name the drivers you care about, such as customer count, ARPU (average revenue per user) and churn. Claude Academy's sample follow-up prompt reads:

> Q4 2025 closed at $8.2M revenue versus the $8.5M forecast. Update the model with actuals and break down the variance—how much came from customer count versus ARPU versus churn? I need to explain the miss to leadership.

Substitute your own quarter, figures and drivers.